An automotive dealer group keeps its infrastructure settings in version control and would like the company-wide Claude spending default, plus each department's default, to be written by the same deployment pipeline.

The pipeline cannot own those values. The Spend Limits API, for Claude Enterprise organizations only, writes and deletes nothing broader than a per-user spend limit, meaning an override for one member. `POST /v1/organizations/spend_limits` accepts only `scope.type: "user"`. Likewise, `DELETE /v1/organizations/spend_limits/{spend_limit_id}` cannot remove seat-tier, group, or organization-level rows.

The work therefore splits in two. An admin configures the seat-tier, group, and organization defaults in claude.ai settings. The pipeline manages individual exceptions, such as a higher limit for one service advisor, by sending a scope like `{"type": "user", "user_id": "user_01AbCdEfGh"}` with an Enterprise Admin API key that carries `write:spend_limits`.